**Which `jwks` type goes with Microsoft Entra? Also, staging lives in a different tenant.**

Use discovery mode. A federation issuer is the record that registers a token issuer with Anthropic for Workload Identity Federation, and Entra publishes an OIDC discovery document at each tenant-specific issuer URL. For AKS pods on Entra Workload Identity with v2.0 tokens, the production record looks like this:

```json
{
  "name": "azure-prod-tenant",
  "issuer_url": "https://login.microsoftonline.com/<TENANT_ID>/v2.0",
  "jwks": { "type": "discovery" },
  "max_jwt_lifetime_seconds": 7500
}
```

Staging needs a second issuer record with its own tenant ID in `issuer_url`. Every Microsoft Entra tenant that you federate with the Claude API gets a separate issuer, so the production record cannot stand in for the staging tenant.